Give the Claude API the final URL of your OpenTelemetry endpoint, not one that forwards elsewhere. Span deliveries stop at a redirect, since the API doesn't follow it. The remedy is to find the URL that the endpoint redirects to and save it in the destination, the configuration that holds your OTLP endpoint. In the Claude Console, this failure is identified by the delivery error "Redirect (status 3xx)".